**Q: We switched our self-hosted Claude Managed Agents server from `anthropic` to `foundry`. Our older agents still display their region, so I assume the pin is still enforced?**

That assumption is wrong. Pinning the region where inference runs, through an agent's `inference_geo` field, works only with the `anthropic` inference provider. After a switch to any other provider, agents that already had a pin continue to run and continue to show the region, but the server disregards the value and gives no warning.

The displayed region is therefore no evidence of where inference now happens. Confirm that the new provider runs in the region your agents pin. That check belongs before the switch, and if you skipped it, do it now. Requests that set `inference_geo` under the new provider are refused.